Priya's warehouse bot answers stock questions for pickers. She switched off its reasoning last week, replies arrive faster, and nobody has complained yet. Should she leave it that way?

Her bot runs Haiku 5.5 on the Claude API with `thinking: {"type": "disabled"}`, a setting that works only at `high` effort or below. The Claude Cookbook's latency optimization guide recommends keeping thinking off only if your own eval shows accuracy holding. In its claims-agent test, published November 2, 2026, the speed gain cost roughly one answer in four: Haiku 5.5 at `high` effort dropped from 97.5% correct to 73.5%.

A quiet week is not an eval. Priya should run the same set of graded questions on Haiku 5.5 with thinking on and with thinking off, then compare accuracy alongside seconds. If accuracy drops below her quality bar, thinking goes back on.